**Why the prompt injection attacks were unseen for every reported model**

No model in the reported results had the attacks tailored to it, because they were optimized against Claude Opus 4.7 and Opus 4.7 was left out of the reported set. A second condition affects how the numbers read: the Claude models ran at high effort, while GPT-5.6 Sol ran at "max" reasoning effort, its top level. These were the settings of the prompt injection test of Claude Code and Codex that Anthropic commissioned from Trajectory Labs.